**Retrieval that happens during the conversation**

Some RAG (Retrieval-Augmented Generation) applications cannot fetch content ahead of time, because the search has to run in real time as the conversation unfolds. For these dynamic cases, the Claude API lets a developer define a custom tool, for example `search_knowledge_base`, and return what it finds as `search_result` blocks inside the `tool_result`. This is called tool-based search. To keep the context from overflowing, trim the output to the most relevant matches before returning it.